Prompt guidance about reasoning depends on exact words, so a developer may add an instruction and see no change in how much Claude thinks. Rewriting it more directly is the remedy. On Claude Fable 5.2, Claude Sonnet 5.5, and Claude Haiku 5.5, a prompt doesn't reliably reduce thinking. The better lever for adaptive thinking on the Claude API has calibrated levels (`low`, `medium`, `high`, `xhigh`, `max`) and should be set first: effort.